Preparing a budget request, the chief operating officer of a gift retailer is asked by her finance colleague what might actually look different half a year after starting with AI.

Anthropic's Enterprise AI Transformation Guide for Retail offers a vision of what a retailer could look like in six months, with three pictures. Customer service could handle peak holiday volumes without adding temporary staff. Category managers could make buying decisions informed by AI-powered demand forecasts that account for thousands of variables. Or marketing teams could generate personalized content for hundreds of customer segments, with conversion rates improving from better-targeted messaging.

She can cite these as Anthropic's description of what could happen in service, buying and marketing. The guide presents them as a vision of AI-first retail and says the organization "could look different," so she words her request the same way.